**Adaptive thinking on Claude Opus 4.6, and answers keep getting cut short. `stop_reason` says `max_tokens`. Fix?**

The response ran out of room. With adaptive thinking (`thinking.type` set to `"adaptive"`), the `max_tokens` limit has to be large enough for the thinking and the answer together, so a figure sized for the answer alone can fall short.

You have two remedies. One is to increase `max_tokens`, which gives both parts more space. The other is to reduce the level in `output_config.effort`, the setting that controls thinking depth in this mode. After either change, rerun a sample of real requests and check whether any still end with that `stop_reason`. If you lowered effort, compare answer quality as well.